**Connecting an MCP server, with or without OAuth, on your own server**

Suppose an agent on a self-hosted Claude Managed Agents server should use an MCP server and authenticate to it with OAuth credentials. Two hosts must be permitted: the one that serves MCP and the one that serves the OAuth token endpoint. Without OAuth credentials, the MCP server's host is the one to permit. In both cases the hosts go on the self-hosted server's allowlist for MCP servers, a step that comes on top of what the hosted guides show.